**What the "migrating from API-key access" message points to**

Claude Code may answer a scheduling attempt with `/schedule is available with Claude for Enterprise — ask your admin about migrating from API-key access`. Two conditions lead to that text: feature-flag fetching is enabled, and the credential in use is either an Anthropic profile or a Console API key. Neither credential satisfies the claude.ai subscription login that cloud scheduled tasks, a research preview feature, require for their CLI command, `/schedule`.